**I'm an owner in Claude Enterprise, not a developer. Is there a button that does what the sign-out API does, and does it work on my own login?**

There is a button. Open the Members page of claude.ai organization settings (https://claude.ai/admin-settings) and use the **Sign out everywhere** action, which needs no Admin API key. It ends the same sessions, trusted devices and OAuth tokens as the Admin API's beta sign-out endpoint, and it removes the same push-notification registrations.

You can't use it on your own account, though. As an owner, you sign out your own sessions from your account settings in claude.ai instead.